**Message format for the Amazon Bedrock `converse` call**

Each message passed to the Amazon Bedrock `converse` call in Python is a dictionary with two keys. `role` is either "user" or "assistant" and identifies who is speaking. `content` is a list of blocks, and a text block is a dictionary with a `text` key. A user's text message to Claude, where the variable `text` holds the string, has this shape:

```python
{"role": "user", "content": [{"text": text}]}
```